An associate general counsel at an insurance company already has a department spreadsheet showing who approves what. She also has a few personal arrangements with her boss that differ from it. She would like to avoid retyping the whole thing.

The cold-start-interview skill of Anthropic's employment-legal plugin (claude-for-legal repository) asks for exactly that document after the practice-setting question. Claude is to say: "If your team has a shared escalation matrix or delegation-of-authority policy set at the team or department level, that's the one I want — paste it or link it."

She pastes or links the department's version. Claude uses it as the baseline and asks about her personal overrides separately. This follows the skill's pacing rule that information probably written down somewhere should be requested as a link or paste before the user is asked to type it from memory.